Working across a code base with many files and folders raises the value of saying exactly where a file is. A loose description like "Review my helper file" does less than a request with the path written out, such as "Can you check my utils/helpers.py file for any performance issues?" Stating locations in this way is the practice of being explicit about file paths when prompting Claude to use the Claude API's text editor tool, `str_replace_based_edit_tool`.